**Life of a deployment in the Anthropic Terraform provider**

**Definition.** An `anthropic_beta_deployment` resource describes a configured instance of an agent. It ties the agent to an environment, credentials, initial events and an optional schedule, which is everything the agent needs to run autonomously.

**Writing the configuration.** Arguments take nested attribute shapes. These lines follow the documented example, whose ID and prompt are sample values:

```terraform
agent = { agent = { id = "agent_011CZkYpogX7uDKUyvBTophP" } }
initial_events = [{ user_message = { content = [{ text = { text = "Compile yesterday's orders into report.md." } }] } }]
schedule = { cron = { expression = "0 9 * * 1-5", timezone = "America/Los_Angeles" } }
```

**Planning.** Any write-only argument stays out of plan output and is never saved to Terraform state. Terraform 1.11 or later is needed to set one.

**Creation.** The deployment has read-only attributes, including its unique `id`, its `created_at` time and its `updated_at` time. Its computed `status` takes one of two values, `active` or `paused`.

**Later updates.** Since a write-only value's changes are invisible to Terraform, a new value is sent only when the argument's `_wo_version` companion is changed too.

**Pausing.** While `status` is `paused`, `paused_reason` explains why. It is null at all other times.

**Archiving.** No separate archived status exists. An archived deployment reports `active` and has `archived_at` set to the time it was archived, whereas `archived_at` is null for a deployment that has not been archived.